**Claude Code versions for PR Steward on self-hosted runners**

PR Steward, which commits fixes to pull requests, can run in a self-hosted environment as long as the environment's runners have Claude Code v2.1.317 or later. The minimum rises on February 16, 2027: from that date, runners need Claude Code v2.1.345 or later to run PR Steward. Update the runners for auto mode before then. Afterward, keep upgrading them as new Claude Code releases come out so that they stay at or above the version PR Steward requires.